**Q: I typed `/invite @Claude` in a Slack channel, tagged it with a question, and got silence. What now?**

Ask whoever manages Claude Tag for that channel to turn Claude on for it, and then try again. Claude Tag is Claude added to your team's Slack workspace as a member, and this is the step to take when an invite and a tag produce no reply. Once Claude has been turned on, tag it with a short question about the channel's recent work. You'll know the problem is fixed when Claude replies in the channel and its answer draws on something that was already posted there.